**Support ticket or more waiting?**

A developer on a bike-share trip assistant has sent test requests and listed his Cloud Storage bucket several times, always getting nothing back. His manager points to a reassuring label in the Claude Console and wants to close the ticket.

That label is the **Active** status of customer-owned storage in Enterprise Frontier Safeguards (EFS, in beta), the feature that keeps a workspace's Sealed Safety Data in your own bucket. **Active** can appear before any objects arrive, so it isn't evidence of delivery. The listing is the test that counts:

```bash
gcloud storage ls gs://acme-claude-retention/8a3f2c1e-5b7d-4e9a-a1c6-2f4e8d0b7c35/safeguards-data/slab/
```

If this command still stops with "One or more URLs matched no objects.", the ticket stays open and he contacts his Anthropic account team.